**Before letting users close a job tab, I check whether any workflows are still alive. Is "not running" the same as "done"?**

No. In Claude Managed Agents (beta), a workflow run is one execution of a program that the agent wrote to coordinate other agents, and it has a wider state than running: open. A run becomes open at `workflow_run.created`, which arrives when the agent starts it. It stays open until `workflow_run.status_ended`, which is always the last `workflow_run.*` event for that run. In between, the run can be running or idle, and idle only means paused, for example at the session's budget. Both count as open. Add the `workflow_run_id` to your live set on `created`, and remove it only on `status_ended`.